Who to engage, when to engage, and why now are three questions that Claude can help users answer, according to one Claude marketplace listing. The listing attributes this ability to a combination of data: intelligence on companies and contacts, joined with news, trigger events, website activity, buyer intent and contextual business insights. The connector that brings these together for Claude is D&B Hoovers.